# Google Sheets or Excel for a tabular review

The tabular-review skill in the corporate-legal plugin (Anthropic's claude-for-legal GitHub repository) can deliver its document-review grid as an Excel workbook or as a Google spreadsheet. The Sheets version, meant for Google Workspace teams, mirrors the Excel structure. The choice belongs to the user: with both formats available, Claude is told to ask for a preference and not to infer one from the environment.

## Where the skill's spec says Sheets is stronger

**Click-to-source links.** Reviewed documents are often stored in Google Drive, which the spec describes as common for VDR (virtual data room) exports and internal repositories. In that case each row's document name should be a hyperlink to the file, something Sheets does natively.

**Concurrent review.** Sheets handles several reviewers at once better than a local `.xlsx` file does. A deal team that wants to divide verification work should use it.

## Where Sheets needs care

**Notes and printing.** The quotes that support each cell go in cell notes, which are persistent annotations, and not in comments, which are collaboration threads. Notes appear on hover, and they become comments when the file is exported to `.xlsx`. They are invisible in print, however. If the grid will be printed or turned into a PDF for a partner meeting, the quotes should also be written into the `Flags` sheet, the sheet that lists flagged cells, so that they survive.

**Size.** Google Sheets has a limit of 10 million cells. The spec expects that a legal review won't reach it, but Claude should warn anyone attempting something like 50,000 documents with 30 columns plus source columns.